A dashboard for a sports-league scheduling tool stacked two bars per request, one for reply tokens and one for reasoning tokens, and the stack always came out taller than the bill. The developer had added together two numbers from this Claude API response:

```json
{
  "usage": {
    "input_tokens": 64,
    "output_tokens": 505,
    "output_tokens_details": {
      "thinking_tokens": 163
    }
  }
}
```

The sum counts the reasoning twice. With thinking, the feature that lets Claude reason before answering, `usage.output_tokens` is already the whole billed output figure. `usage.output_tokens_details.thinking_tokens` reports the slice of that figure that went to thinking. Here the bill covers 505 output tokens, and 163 of those 505 were thinking; the total is not 668. The chart should draw a single bar of `output_tokens` and shade the `thinking_tokens` share inside it.